Two weeks before a trade show, the lead engineer of a warehouse inventory tool is asked whether letting people sign in through their Claude accounts is stable enough to promise to paying customers. The feature in question is Claude Platform OAuth, and its status shapes the answer. Claude Platform OAuth is a Beta Service, which means prerelease software. It is provided under the developer's agreement with Anthropic, such as the Commercial Terms of Service (anthropic.com/legal/commercial-terms), together with the Service Specific Terms (anthropic.com/legal/service-specific-terms). While the beta lasts, its endpoints, its parameters and its behavior can all change. Anthropic also warns that it might not be suitable for production use. The engineer can therefore tell the sales team that integration code written today may need revising during the beta, and that both sets of terms apply to the work.